If leaving an interactive Claude Code session brings up a question that lists something Claude Code was unable to check, automatic removal has been held back. Two failures cause this: the changes in the worktree couldn't be counted, or the checked-out submodules couldn't be inspected. The decision about the git worktree, the separate checkout Claude created, passes to you. Claude Code handles a worktree whose state can't be verified in this way, by prompting rather than deleting.